# Appending correctly: when the kind of note decides its form

Preserved thinking is stable on the Claude API, Amazon Bedrock, Claude Platform on AWS, Google Cloud, and Microsoft Foundry. Its basic rule concerns position. Everything already sent stays as it was, an update is added at the end of the conversation, and it remains there on later requests. Altering the system prompt, the tools, or an earlier message can invalidate the thinking after it, so the request fails the prefix check and can get a 400 error.

Position alone doesn't settle every case. Four kinds of note have their own guidance.

Two of them depend on the note's lifetime or author. A reminder that matters for a single turn, such as a request to keep the next reply short, is sent as a system message that clears itself. A system message is a `role: "system"` entry in `messages`, available on models that accept it. Words that the user types while a tool loop is running are added to the user message.

The other two depend on the model version. On Claude Opus 5.6, a decision or handoff note that follows tool results should open with a line that introduces it, because the model might otherwise ignore the note. On Claude Sonnet 5.6, a question that asks for only a number needs the application's instruction placed before the question, inside the user message, or the model might miscalculate:

```json
{
  "role": "user",
  "content": [
    { "type": "text", "text": "Use the revised shipping rate." },
    { "type": "text", "text": "What is the order total? Give only the number." }
  ]
}
```